**A single leading slash in Claude Code `Read` and `Edit` rules**

A pattern such as `/Users/alice/file` in a Claude Code `Read` or `Edit` permission rule isn't an absolute path, even though it looks like one. One leading slash anchors the pattern at the settings source, meaning a directory associated with the place where the rule is defined, and not at the filesystem root. The absolute version is `//Users/alice/file`, with the slash doubled:

```json
{
  "permissions": {
    "deny": [
      "Read(//Users/alice/file)"
    ]
  }
}
```